# GitHub connector write tools in Claude Desktop v3.6556.1

`managedMcpServers` entries with `server: "github"` became stricter in Claude Desktop v3.6556.1 (2026-10-22). Nine more write tools, among them `issue_write`, `pull_request_review_write` and `label_write`, began asking before every call. A `toolPolicy` key with a tool's exact name, or `"*"`, could still allow them. `actions_run_trigger` was handled differently: it began asking before every call whatever `toolPolicy` says, although `toolPolicy` can still block it. In v4.29.0 (2026-10-27), `pull_request_review_write` also started asking regardless of `toolPolicy`.